**I always end shell scripts with `exec` on the final command. Should I do the same in my `spawn-runner` hook?**

Not if the hook depends on an `EXIT` trap to keep failures retryable. In Claude Code self-hosted environments (public beta on Team and Enterprise plans), the orchestrator runs the `spawn-runner` hook to start on-demand runners, and a shell hook can use this trap to turn failures into exit 1:

```bash
trap 'rc=$?; [ "$rc" -eq 0 ] || [ -n "${PERMANENT:-}" ] || exit 1' EXIT
```

`exec` replaces the shell, so the trap never runs, and a status of 2 or higher from that last command blocks the session. Run the last command without `exec`. Session wrapper scripts, set with `--exec-path`, are a separate extension point, and those do end by `exec`-ing into `$CLAUDE_RUNNER_CLAUDE_BIN`.